A topic can come up in more than one Slack channel, and when related conversations span several channels Claude is told to place them together in its report. The same report should call out what was settled and what was left open, following the instruction "Highlight any conclusions, decisions, or unresolved questions." Both rules are part of how results are presented by the Slack plugin's `find-discussions` command, which lives in Anthropic's knowledge-work-plugins GitHub repository.